**Q: I finished the Chief of Staff breakout in the agent-sdk-workshop. Is there a fuller version of this kind of agent from Anthropic?**

There is. The anthropics/claude-cookbooks repository contains `chief_of_staff_agent`, located at `claude_agent_sdk/chief_of_staff_agent`. It is more elaborate than the agent-sdk-workshop breakout, and it includes financial modeling sub-agents and compliance checks. The workshop's starting config, by comparison, enables the `summarizer` and `writer` sub-agents with the `schedule`, `knowledge` and `memory` tools. The workshop recommends studying the cookbook example afterward. You can find it here:

```text
https://github.com/anthropics/claude-cookbooks/tree/main/claude_agent_sdk/chief_of_staff_agent
```